Connections in Linked billing (beta, Claude API) tie a customer's Claude organization to the user profile that represents them, and they usually end in one of three ways:

1. The customer unlinks the developer's app.
2. An Admin of the developer's organization unlinks the customer in the Claude Console.
3. The developer's back end ends the connection through the API.

Less common ways exist too. Anthropic sends the developer no notice in the first case, so the developer needs to check whether customers are still linked.